Code changes from Claude Code keep opening in a separate viewer in Android Studio, and Ravi, who lives on the command line, wants to read them in the terminal instead. He started Claude Code from a standalone terminal to change this, ran `/config`, and found no relevant option.

When connected to a JetBrains IDE through its plugin, Claude Code opens diffs, the views of changed lines, in the IDE diff viewer. The **Diff tool** entry in `/config`, backed by the `diffTool` setting, controls this: `auto` shows diffs in the IDE, and `terminal` keeps them in the terminal. The entry is listed only while Claude Code is connected to the IDE, so Ravi's unconnected session hid it. He either runs `claude` from the JetBrains terminal or runs `/ide` first, then opens `/config` and picks `terminal`.